**Q: A colleague told me Zoom's chatbot-nodejs-quickstart only shows how to set up a bot and post a message. Is that really all it covers?**

It covers much more. According to the Team Chat samples reference in the Zoom plugin for Claude, chatbot-nodejs-quickstart is an official tutorial series of 9 episodes that runs from setup to advanced features. Your colleague described the first topic only. The full list is:

1. Setup and sending messages
2. Handling events
3. Slash commands
4. Markdown and emojis
5. Reactions and interactive messages
6. Threaded replies
7. Searching messages via API
8. Scheduling messages
9. Zoom Workplace App integration

The code lives at github.com/zoom/chatbot-nodejs-quickstart and is written in Node.js.